An Android developer building a language-exchange app wants Zoom video inside it. She searches the public package registries she normally uses for dependencies and cannot find Zoom's kit for her platform.

It is not published there. The Marketplace reference in the Zoom plugin, a partner-built Claude plugin in Anthropic's knowledge-work-plugins repository, flags this as important: the Zoom Meeting SDK and Video SDK (software development kits) must be downloaded from the Zoom App Marketplace after signing in, and they are not available on public package managers. The one exception is the Web SDKs, which come via npm.

For her Android build, she signs in at marketplace.zoom.us and gets the package from her app's **Download** section. A teammate working on the browser version of the product can install the Web SDK through npm instead.